Omar has shipped open-source libraries for years and always adds an introductory file for readers to every folder. Now he is packaging a skill for Claude to share on GitHub and reaches for the same habit. Anthropic's skills guide tells him to stop at the skill folder's edge: a README.md should not be included inside it. All of the skill's documentation belongs either in SKILL.md, the required main file, or in the optional references/ directory.

The rule covers only the skill folder. The guide notes that when a skill is distributed via GitHub, a repo-level README for human users is still wanted. Omar therefore moves his skill's documentation into SKILL.md and references/, and keeps one README at the repository level for visitors.